A consultant assigned one AI agent per country for a market study, planning to merge the reports at the end. Midway, he realizes that a supplier uncovered by the agent covering Brazil matters right now to the one covering Chile.

Whether agents need each other's findings is the test that Anthropic's "Multi-agent coordination patterns" post, dated April 10, 2026, applies here. Agent teams, persistent workers under a coordinator, fit when agents work on separate partitions that don't interact, as in a codebase migration where each teammate handles its service and the coordinator combines results at the end. Shared state, a common store that all agents read and write, fits when the work is collaborative and findings should flow between agents in real time.

Anthropic says that once teammates need to communicate with each other rather than only share final results, shared state makes that more natural.